Fundrise, a real estate investment platform, automated over 50% of its total support volume within three months of implementing Fin, Intercom's Claude-powered AI agent, while maintaining a 95% response accuracy rate. Anthropic's Intercom case study also reports that Fin helped reduce Fundrise's case volume by nearly 50% year-over-year during seasonal support spikes. With routine inquiries handled, the Investor Relations team at Fundrise could focus on complex investment strategy questions instead of password resets or account statement queries.